**I tested `toolRunner.streaming()` in Java with a tiny token limit, and the truncated tool call never ran. So the runner screens out bad calls and I can delete my validation code?**

Keep the validation. Your test covered only one of two failure cases, and the streaming tool runner in the Anthropic Java SDK treats them differently:

- A tool call that `max_tokens` cut off is skipped. This is what you observed.
- A tool call with invalid JSON as its input is run anyway.

Because `toolRunner.streaming()` executes the tools itself while yielding one `StreamResponse` per turn, the check belongs inside the tool. Have each tool confirm that the input Claude sent contains the values it needs, and stop before doing any work when they're missing.